A retailer's counsel, Gabriel, has two tools to classify under the EU AI Act. The company commissioned one from a contractor and sells it in France under its own brand. It merely bought the other and uses it in its offices. The ai-inventory skill in the ai-governance-legal plugin, part of Anthropic's claude-for-legal repository, separates the cases with two role tests.

A provider develops an AI system, or has it developed, and places it on the EU market or puts it into service under its own name or trademark. A deployer uses a system under its own authority, other than for personal non-professional use, and the skill calls this the most common role inside companies.

On those tests the branded tool points to provider and the office tool to deployer. The skill tags the recorded basis `[verify against current AI Act text]` for Gabriel to check.